Your first request to `claude-opus-5-6` on Claude Models on Google Cloud (Google managed) comes back as a 403. Read the message: the words `requires data sharing` point to a setting that is still off. Projects with zero data retention approval for Claude Opus 5.6 are exempt from this error. If zero data retention is what you need, don't enable the setting, and talk to your Anthropic or Google Cloud account team. Otherwise, the fix that meets the retention requirement, at the cost of Anthropic having access to your prompts and the model's responses, is data sharing.